# Three points of failure in a Claude Enterprise MCP tunnel

A request that travels through an MCP tunnel depends on three things: a connection, a handshake and a route. Diagnosis takes them in that order, using the logs of the tunnel client (`tunnel-client`) and the proxy (`mcp-proxy`). On a research preview tunnel, the method applies from release 3.0.0.

**The connection.** Begin with the tunnel client's link to Anthropic. On Helm, confirm that each pod is Ready, a state that takes at least one connection:

```bash
kubectl -n mcp-tunnel get pods -l app.kubernetes.io/component=gateway
```

On Docker Compose, run the `doctor` command given in the troubleshooting case "The tunnel client never connects". Every result has a case to follow, and that includes a pass.

**The handshake.** Second comes TLS between Anthropic and the proxy. The proxy's log records a failure here with one of two messages: `tls handshake failed` or `refused inner TLS handshake`.

**The route.** Last is the proxy's routing to your MCP server. The proxy writes one of two things at this stage: `request completed` with the status that your server returned, or a proxy error. Look under proxy errors for `421` and for redirects. When the status is `404`, inspect the connector URL, since a wrong path in it can be the cause.

One outcome falls outside the three stages: neither log contains anything for the request. In that case, turn to the troubleshooting case "Adding the connector fails, or no tools appear" and carry out its organization, certificate and route checks.